**I've got a folder of loose Python scripts that call Claude, with no `requirements.txt` or anything. Do I need to create one to get onto `anthropic` 1.x?**

No new manifest is needed. When nothing declares the `anthropic` package, the 0.x to 1.x upgrade has two parts: update the scripts, then install 1.x with an install command. With pip, that could look like this:

```bash
pip install "anthropic>=1,<2"
```

Confirm first that a 1.x release is published, using `pip index versions anthropic`, and aim for the newest 1.x listed.

The same approach holds when `anthropic` arrives transitively, meaning another package pulls it in rather than your project naming it. Don't invent a manifest for the occasion; write the install command down in your upgrade notes.